A developer might need the same edit applied throughout many files, a search narrowed down before Claude looks at the matches, or several unrelated commands launched simultaneously. What these jobs have in common is a large number of related tool calls. In Claude Code, such work is a good reason to try Code Mode, where Claude puts multiple tool calls into one piece of JavaScript that Claude Code runs. The feature is experimental and has to be turned on first.